**A reviewer noticed that our final Claude API latency numbers came from the same eval tasks we searched on. Did we do it wrong?**

Not necessarily. A measured latency search, which weighs many latency changes on an eval and ends by re-running its results, sets tasks aside for that final re-run on one condition only: both the search set and the held-out set must keep enough tasks for the percentile you chose. If splitting your eval would have left either set short, the right procedure was a fresh pass over the same tasks.

Check two things. The final numbers should come from a fresh pass, and the report should state that the re-run used the same tasks as the search.